Fatima administers logins for a university lab. She registered a researcher's new data server as `http://localhost:3000`, and now every sign-in attempt stops with an `invalid_target` error.

The researcher's server is an OAuth-protected MCP server over HTTP. During authorization, an MCP client sends a `resource` value, the URL of the MCP server for which it wants a token. If the authorization server rejects that value, the error might be `invalid_target`, though it doesn't have to be.

The fix is to register the MCP server's URL exactly as clients send it, including the path and any trailing slash. Here the clients connect to `http://localhost:3000/mcp`, so Fatima registers that full string. If clients sent the URL with a slash at the end, the registration would need the slash too.